A paralegal named Ines added Anthropic's pre-built Legal plugin to Claude and wants it to follow her firm's clause positions. She tried to begin in her browser, and Claude replied that this is only available in the desktop app.

What Ines wants is a customize session, a conversation in which Claude rewrites a plugin's generic skills around a team's tools, standards, and reference material. A plugin is the package of skills and connectors for a role. To start the session:

1. Open your plugins.
2. Select the plugin.
3. Choose **Edit with Claude** from its menu.

When Claude says that customizing is only available in the desktop app, the session has to be started there, so Ines repeats these steps in Claude Desktop. Plugins added on the web or in Claude Desktop are saved to her account and not to her computer.